A bookkeeper reviewing a client's TRES Finance setup notices that a long-running consolidation rule currently matches only a handful of entries, and he suspects it is broken. The `tres-rollup-rules` skill in the TRES Finance plugin for Claude Code warns never to judge an existing rollup rule by its current match count alone. A rule that has been running has already rolled up its pool of sub-transactions, so the live, non-rollup ones that remain are just the recent unprocessed few. A hard-working rule therefore looks idle. The skill also avoids duplicating such rules: when proposing new ones, it skips any (account, assetKey, direction) tuple already covered by an Active or Pending rule. The small number the bookkeeper saw is not evidence that a replacement rule is needed.